Claude's centralized management is generally available on Enterprise plans on the web. Anthropic aims the feature at IT and admins. To begin, an admin goes to admin.claude.com and starts setup. The feature puts a parent organization above a company's Claude organizations, and enrollment can't be undone once it has happened.